**A plan built on a click that never happened**

When `claude-opus-5-6` asks in one turn to click a field, type into it and press Enter, the last two steps were chosen on the premise that the click works. If the click fails, your application leaves the typing and the key press undone. It also can't stay silent about them, because the Claude API rejects a request with unanswered calls, so each gets an error result reading `Not executed: an earlier action in this turn failed.` In browser use, this stop-but-answer behavior is the halt rule.